A contract engineer is working under a shared team login while finishing a comparison of frame designs. He worries that the wrong person's name will end up on an approval, and he has no wish to scroll through machine-readable records.

The trade-study-report skill in the Claude for Manufacturing plugin sets three rules here, all per `../../shared/replies.md`. First, the name on an approval is asked for and never taken from the account, so Claude asks him who it is. Second, a record handed to another skill is saved and summarised, never pasted as raw YAML. Third, memory blocks are written where the plant's memory lives. Documents meant for people, such as the decision memo, are treated differently from handoff records: they are printed in the reply in full.